**What exactly is "Windsor.ai for Finance" in the Claude marketplace?**

Windsor.ai for Finance is a Claude plugin made by Windsor.ai and listed in the Claude marketplace. Its purpose is reporting on payments, subscriptions and accounting from inside Claude, with the data reached through Windsor.ai. Six services are covered: Stripe, QuickBooks, PayPal, Xero, Chargebee and Braintree. A user who keeps payment data in Stripe and books in QuickBooks, for example, can ask Claude about both through this one plugin. It comes with a connector named Windsor Finance, five skills, three slash commands for standard reports, and a finance analyst called finance-analyst for multi-step work.